# Office hours: "I already have a tool called wait"

*A developer and a mentor discuss async tools in the Claude Messages API.*

**Developer:** My `tools` list has a custom tool named `wait`. I sent a `tool_result` with `status: "running"` and got `a request with a running or late result needs an entry for the wait tool`. Why?

**Mentor:** Sharing the name doesn't make your tool the wait tool. That block is a running result, and a later result for the same call would be a late result. Either one needs the real wait tool in `tools`. Rename your custom tool and its earlier calls in `messages`, and then declare the wait tool.

**Developer:** Suppose the real one is in `tools`, and I define my custom `wait` mid-conversation in a `tool_addition` block.

**Mentor:** Your tool then replaces the wait tool. Referencing `wait` afterward won't restore it until you rename the custom tool or remove the block. Renaming covers every block that defines it, plus its earlier calls. Removing the block is an option only when Claude never called that tool.

**Developer:** That block sits in a `system` message that I've already sent.

**Mentor:** Editing it invalidates the prompt cache from there on, and later thinking blocks can fail the prefix check. Also look for a `tool_removal` block that withdrew the wait tool. If one exists, add the tool back as well.

**Developer:** This conversation is on a message thread. Can my next continue request carry the fix?

**Mentor:** Not for either case. A continue request can't send `tools`, so it can't declare a missing wait tool. Make the edits in your own copy of the conversation and replay it in a new create request.